**Q: Before I file tickets with our infra team: what's the checklist for a first self-hosted Managed Agents session? Do they need to open inbound ports?**

No inbound ports, since the worker needs only outbound HTTPS. For Claude Managed Agents (beta) on the Claude API with the `ant` worker, the process that runs tool calls on your host, gather four things:

1. An existing agent, with its agent ID noted.
2. A Linux or macOS worker host that has `/bin/bash` at that exact path.
3. A Claude API key for creating sessions and reading queue stats. Keep it off the worker host, where agent tool calls could read it.
4. The `ant` CLI or an SDK on your own machine, which is where those session and stats calls run.

Worker authentication changes on cloud platforms.